Nothing ever appears in one column of a library-cataloguing company's admin screen. The developer added it to show, for each library client, a history of access to the safety material stored in that library's bucket, and now suspects a broken query.

The query may be fine. The company offers Enterprise Frontier Safeguards (EFS) to its clients on Claude Platform, and the stored material is their Sealed Safety Data. The entries the developer expected are Access Transparency records, which reach the company through its Compliance API Activity Feed. On Claude Platform, safety data that sits in a bucket currently gets no Access Transparency record at all. Sealed Safety Data is such data, so there is no record to fetch for it, and the column has nothing to display.